**Where's a reference implementation for summarizing legal docs with Claude?**

The Claude Cookbook has one. Its summarization recipe shows an example legal summarization implementation using Claude, and you can find it at https://platform.claude.com/cookbook/capabilities-summarization-guide.

Legal summarization with Claude means condensing legal documents and extracting their key information, and the use case covers contract review, litigation prep and regulatory work. Before adapting the recipe to your own documents, do two things. Determine the specific details your summaries should extract, since no document has a single correct summary, and establish the success criteria you will use to judge quality.